An administrator who wants an inventory of Claude Platform federation rules, the Workload Identity Federation (WIF) bindings between issuers and service accounts, can get it from the Python SDK and then retire an unwanted entry by ID. The archive result reports the `id` and the `archived_at` value. Passing `issuer_id="fdis_..."` would restrict the inventory to a single issuer. The methods are `list()` and `archive()` on `client.organization.federation.rules`:

```python
import anthropic

client = anthropic.Anthropic()

for rule in client.organization.federation.rules.list():
    print(rule.id, rule.name)

archived = client.organization.federation.rules.archive(
    "fdrl_01ABCDEFabcdef0123456789XY"
)
print(archived.id, archived.archived_at)
```